**Q: Five-hour reset in Claude: what does it do?**

It returns your five-hour session limit to full, and it does so right away. The five-hour reset is one type of limit reset, an offer Claude gives occasionally to eligible plans, and each type restores a different part of your usage. This one acts on the five-hour session limit. The weekly usage limit has its own type, the weekly reset. You can use a five-hour reset before you've reached the session limit, but there is no way to undo it afterward. On Team plans that have shared daily and weekly limits on the whole team's total usage, those shared limits aren't cleared.